After the collector's domain has been added to a cloud environment's allowlist, a Claude Code cloud session that was already running still won't see the change in its OpenTelemetry export. The update takes effect for telemetry only in a session started afterward, so begin a new one. In a Claude Tag channel, the way to do that is to post the message `@Claude !restart`.